**Exercise with solution: a build tool that reports as it goes (Claude async tools, Python)**

**Problem.** A developer starts from Anthropic's Python async tool loop for the Messages API, in which a slow call is answered with a running result and later with a final one. The new tool launches a compiler as a child process, and the developer wants Claude to receive log lines before the build ends. What has to change?

**Solution.**

*Collecting output.* The tutorial's waiting code handles only calls that finish. Log lines sent mid-build are progress updates, so that code must also handle new output.

*Storing output.* The helper that adds results to `messages` needs its own way to tell the first running result of a call from a later update, because both have the same `status`. If it skips an update, the log lines are kept and no request goes out.

*Trusting output.* A build log can carry text from outside the developer's control and is treated as untrusted. Should a later tool deploy the build, that step is risky, and Anthropic's guidance on handling async tool output safely applies to it.

*Bounding the work.* A hung compiler must not leave a call open forever, so the build gets a time limit. The developer also verifies that the cleanup code can stop the work, the compiler's child process included.

*Ending a stopped build.* Cleanup closes the call with a failed result whose text begins with what identifies the work, here a target named `web`:

```python
{
    "type": "tool_result",
    "tool_use_id": tool_use_id,
    "content": "web: This tool call was stopped before it finished. Its outcome is unknown.",
    "status": "failed",
}
```

The `tool_use_id` is the ID of the original build call.